Installing the Anthropic SDK alone leaves a PHP or Ruby app one dependency short for Claude Models on Google Cloud (Anthropic managed). PHP fills the gap with `composer require anthropic-ai/sdk google/auth`, and Ruby with `gem install anthropic googleauth`. The companion's name has a slash in Composer and is a single word as a gem. From there, PHP code writes `use Anthropic\GoogleCloud\Client;` and then `new Client()`, while Ruby code gets its beta client from `Anthropic::GoogleCloudClient.new`.